A platform engineer is writing the AWS permissions for an agent that runs test suites for a mobile game's backend on company machines. He would like to grant the right access at the start and avoid guessing at actions one by one.

The agent uses a self-hosted sandbox in Claude Managed Agents (beta) on Claude Platform on AWS, where a worker process on his infrastructure executes the tool calls. The IAM principal that the worker runs as needs two things. First, he attaches the managed policy `AnthropicSelfHostedEnvironmentAccess` to it. Second, he writes a policy of his own that grants two AWS Security Token Service (AWS STS) actions:

- `sts:GetWebIdentityToken`
- `sts:TagGetWebIdentityToken`

Both STS actions are required in addition to the managed policy.